Supermetrics, a marketing data company that offers a Claude connector to customers, also uses Claude company-wide. Claude Code is its engineering default, and Claude Cowork handles internal workflows, reporting and research. During an incident, Claude is the engineering team's first call, combing metadata and logs to find what broke and where. CTO Duleepa Wijayawardhana explained the reasoning: "If we're asking marketers to trust AI with their decisions, we have to prove we trust it with ours first."